A 3D-printing shop's Python script lets Claude price jobs with a slicer tool. If slicing fails, the owner wants the run to end right there, before Claude sees the error and carries on.

By default, the Python SDK's tool runner (beta) passes tool errors back to Claude. To see them first, call `runner.generate_tool_call_response()` inside the loop when the stop reason is `tool_use`. It returns a dict shaped like `{"role": "user", "content": [...]}`, and failed results are the blocks marked `is_error`.

```python
runner = client.beta.messages.tool_runner(
    model="claude-opus-5-6",
    max_tokens=1024,
    tools=[slice_model],
    messages=[{"role": "user", "content": "Quote bracket.stl."}],
)

for message in runner:
    if message.stop_reason == "tool_use":
        tool_response = runner.generate_tool_call_response()
        if tool_response is not None:
            for block in tool_response["content"]:
                if block.get("is_error"):
                    raise RuntimeError(f"Tool failed: {json.dumps(block['content'])}")
```

Here `slice_model` is the shop's own tool. Raising the exception stops the loop. Logging the block instead lets the loop continue, leaving Claude to handle the error.